"It says my company turned this off, but you told me it's on," a contractor writes to the admin who set up his access. He reaches Claude through the company's gateway with a single token and has never signed in any other way.

Both of them are right. Claude Code can show "Fast mode has been disabled by your organization" behind a gateway even when the organization has fast mode, the higher-speed and higher-cost configuration behind `/fast`, enabled. It happens when someone authenticates with `ANTHROPIC_AUTH_TOKEN` alone: no claude.ai login, no API key, and no successful availability check cached from earlier. In that situation, Claude Code doesn't send the availability request at all and treats fast mode as disabled by the organization.

The contractor should set `CLAUDE_CODE_SKIP_FAST_MODE_ORG_CHECK=1`, which skips the check entirely. `CLAUDE_CODE_SKIP_FAST_MODE_NETWORK_ERRORS` doesn't apply to this case.